Where do the instructions go that tell a Claude Managed Agents agent how to act in its sessions? They are part of the agent object, not of each user message. In Python you pass them as `system` when calling `client.beta.agents.create`, along with a model such as `claude-opus-5-6`. That same call accepts `tools`, where Anthropic's built-in `agent_toolset_20260401` entry may be followed by tools you define yourself.

```python
import anthropic

client = anthropic.Anthropic()

builtin = {
    "type": "agent_toolset_20260401",
    "default_config": {"permission_policy": {"type": "auto"}},
    "configs": [
        {"name": "web_fetch", "enabled": False},
        {"name": "web_search", "enabled": False},
    ],
}
run_tests = {
    "type": "custom",
    "name": "run_tests",
    "description": "Run the test suite",
    "input_schema": {
        "type": "object",
        "properties": {"test_path": {"type": "string", "description": "Path to test file"}},
        "required": ["test_path"],
    },
    "permission_policy": {"type": "auto"},
}

agent = client.beta.agents.create(
    name="Code Reviewer",
    model="claude-opus-5-6",
    system="You are a senior code reviewer.",
    tools=[builtin, run_tests],
)
```